**Decision guide: `limited` or `unrestricted` networking for a Claude Managed Agents cloud environment**

In Claude Managed Agents (beta), an environment defines the sandbox where an agent runs, and its `networking` value controls outbound traffic. The choice between modes depends mostly on one question: can you name the needed hosts ahead of time?

*You know the hosts.* Choose `limited` and list them explicitly in `allowed_hosts`. This value opens `api.example.com` and, for an agent that installs packages, the package manager hosts (a set of public registries and code hosts):

```json
{
  "type": "limited",
  "allowed_hosts": ["api.example.com"],
  "allow_package_managers": true
}
```

*The agent only searches and fetches the web.* An agent that uses nothing but `web_search` and `web_fetch` can stay on `limited` as long as you can list its sites. Under `limited`, `allowed_hosts` governs those two tools too, so the sites belong in that list. Remember that each entry also becomes reachable from code in the sandbox.

*Sandbox code must call Claude.* With `limited`, such calls are possible only when `allowed_hosts` lets the sandbox reach `api.anthropic.com`. Even then, the Claude API refuses some of them, based on what the call does and on which organization owns its key. It refuses fewer of them before December 14, 2026. Whichever mode you choose, do not hand the agent a Claude API key or access token.

*The destinations cannot be listed in advance.* This is the only case that calls for `unrestricted`. Leave secrets and sensitive files outside the sandbox, and supply just the credentials that the task requires. Consider switching the `bash` tool's permission policy, which decides whether commands need approval, to `always_ask` or `auto`, and keep an eye on the session's events.